**My command-line tool calls Claude through Foundry in Python, and I'd like the words to appear as they arrive rather than all at the end. No asyncio in this project. Possible?**

Yes, this is streaming, and the synchronous `AnthropicFoundry` client in the Anthropic Python SDK supports it. Open `client.messages.stream` in a `with` block, then loop over `stream.text_stream`:

```python
from anthropic import AnthropicFoundry

client = AnthropicFoundry(api_key="...", resource="my-resource")

with client.messages.stream(
    model="claude-sonnet-5-6",
    max_tokens=1024,
    messages=[{"role": "user", "content": "Write a haiku about programming"}],
) as stream:
    for text in stream.text_stream:
        print(text, end="", flush=True)
```

Each pass of the loop gives you a piece of text. Using `end=""` keeps the pieces joined without added newlines, and `flush=True` shows each one immediately.